Social posts staged in HubSpot are tied to a campaign through its ID. That ID is the `id` returned by `POST /marketing/v3/campaigns`, and Claude keeps it for later post association. The request body carries `name`, `startDate`, `endDate`, a `currencyCode` drawn from the Business context block (AUD, for example), and a `utm` object with three keys:

```
"utm": {
  "source": "social",
  "medium": "owned",
  "campaign": "summer-sale-2026"
}
```

This campaign-creation step is laid out in the social-content-engine skill of Anthropic's Small Business plugin.